`usage.input_tokens` and `usage.output_tokens` hold the token counts of a non-streaming Claude Messages API response. A shell script stores them by piping the captured JSON body, here `$response`, through `jq`. A streamed reply reports its output count in the `message_delta` event instead, in the form `"usage":{"output_tokens":12}`.

```bash
input_tokens=$(echo "$response" | jq -r '.usage.input_tokens')
output_tokens=$(echo "$response" | jq -r '.usage.output_tokens')
```